WACC, the weighted average cost of capital, is calculated in step 6 of the DCF process in the initiating-coverage skill's valuation reference in Anthropic's financial-services repository:

```
WACC = (E/V × Cost of Equity) + (D/V × Cost of Debt × (1 - Tax Rate))
```

E/V is the market value of equity divided by total value, and D/V is the market value of debt divided by total value. If the target capital structure is significantly different from the current one, the reference says to use the target.